`state.json` (hillclimb state schema v2) is the only file shared by the two components that build an eval report on Claude Platform. An adapter sits upstream of it and reads the run directory in whatever form that directory takes. A renderer sits downstream, consuming the state and producing `report.html`. Because the handoff is a single file, knowledge of the run directory's layout belongs in the adapter, while the renderer works from the state it receives.